Viktor maintains a small monitoring client that turns failed agent jobs into chat notifications. It has one branch per failure kind, and he worries that it will crash on a kind he never coded for. The failures come from `GET /v1/deployment_runs` in Claude Managed Agents (beta), where a failed deployment run has an `error` object with a `type` and a human-readable `message`.

One of the types is `unknown_error`, which means that an unknown or unexpected error caused the run to fail:

```json
{
  "error": {
    "message": "message",
    "type": "unknown_error"
  }
}
```

It is a fallback variant, and clients that do not recognize a new error type can match on `message` alone. Viktor adds a default branch that handles both `unknown_error` and any unfamiliar `type` by working from the `message` text and posting it in the notification.